**We're on a Claude Team plan and I'm trying to explain to my manager why we'd roll skills out centrally. What's the reasoning behind that feature?**

Anthropic's stated reasoning, from its December 18, 2025 announcement, is that central provisioning "gives organizations consistent, approved workflows across teams while letting individual users customize their experience." Skills are repeatable workflows that you teach Claude, and admins on the Claude Team and Enterprise plans can provision them from Admin Settings. Provisioned skills are enabled by default for all users, which supports the consistency. Users can still toggle any individual skill off, which leaves room for personal customization.